When Anthropic has verified a developer's identity, plugins from that developer can show the Verified developer tier on the Claude marketplace. One plugin holding this tier is made by Pagespool and, by its listing's description, gives a user a Minecraft world with the real streets, houses and hills of a town they name. That Verified plugin is called Real City Map Design for Minecraft.